# Design Note: A Pipeline That Grants Teams Their Tools with Claude Tag Bundles

Granting teams their tools from a pipeline is one of the main uses of Claude Tag Bundles, which are named sets of access attached to Slack channels or workspaces. The other uses are sharing access across channels or a workspace, taking access back, and updating the instructions for a set of tools. This design uses the Python SDK with the Claude Tag API, a beta for Claude Enterprise organizations.

**Lookup.** The pipeline maps names to `capp_` IDs. Iterating over `list()` fetches extra pages automatically, and `retrieve()` reads one Bundle by ID.

```python
client = anthropic.Anthropic()

ids = {}
for bundle in client.beta.organization.claude_tag.bundles.list():
    ids[bundle.display_name] = bundle.id
```

Results arrive newest first in `data`, paginated with `next_page`. Every item has `type` (`"bundle"`), `id`, `display_name`, `description`, `instructions`, `created_at`, and `updated_at`.

**Attachment.** For workspace-wide access, the pipeline takes the `slws_` ID from List Slack Workspaces:

```python
client.beta.organization.claude_tag.bundles.targets.create(
    ids["Support tools"],
    target={
        "type": "slack_workspace",
        "slack_workspace_id": "slws_011CZkZnWa7xPc3uJfZe5LgT",
    },
)
```

Setup must come first. A channel or workspace has an API ID only once it is set up, and attaching never sets up a channel.

**Maintenance.** Besides attaching and detaching, the pipeline can edit a Bundle's instructions, GitHub repositories, plugins, outside-service credentials, and allowed and blocked domains.

**Alternatives.** Instructions meant for one channel or workspace go in the Claude Tag settings. An organization already on Terraform can manage Claude Tag with it.